**Chats vanish once Office starts providing the Entra ID sign-in**

A user in a third-party platform deployment without a Claude account may build up history while Office has never supplied a Microsoft Entra ID sign-in, then find the list no longer shows it after Office begins to do so. Nothing was erased: the files remain on disk on that device. They are also not migrated to the directory account. The earlier chats were tied to the installation, because Claude for M365 saved them under its per-installation fallback identifier.